**Q: Did the Advantage Solutions store-routing model really start as one employee's weekend project?**

Yes. A member of the retail merchandising team at Advantage Solutions built the dynamic store-routing model in Claude Code as a weekend project. That person was one of the super-users who emerged in the company's 150-person Claude pilot. According to Anthropic's case study, the model went on to be used in live client pitches, and it was also being piloted to engage current clients and sharpen their retail execution strategy. It was still a prototype at that point, and Advantage Solutions, a North American retail services provider, was turning it into a deployable solution.